**My understanding is that the Orion plugin for Claude can take my meeting notes and pull out who needs to do what next. Is that right?**

Yes. Capturing follow-ups is one of the uses Orion describes for the plugin. It turns meeting notes into a clean summary in which action items, their owners and the next steps are clearly identified. Orion's stated purpose for this feature is that nothing gets lost between the conversation and the CRM, which in this case is Redtail, Orion's customer relationship management system. The same plugin also connects Claude to Orion Connect, Orion's portfolio accounting solution.